**One saved effort level across a model's different IDs**

You might select a model in Claude Code by alias, by an ID with a date suffix, by its `[1m]` variant, or by a provider's own ID. All of these read the same saved options, as long as a provider-specific ID is one Claude Code recognizes. That works because Claude Code writes a single entry under the canonical model name, for example `claude-opus-5-5`, in the `modelSettings` key of the settings file.